**Questions and answers: telemetry destinations on Google Cloud (Anthropic managed)**

A telemetry destination is an OTLP/HTTP endpoint that receives an organization's OpenTelemetry spans. Creating one is a beta call in the Claude API.

*Which URL and credentials does the create call use on Google Cloud (Anthropic managed)?*

The request is a POST to `claude.googleapis.com` with the project in the path. It sends `anthropic-version: 2026-10-21` and a bearer token printed by `gcloud auth application-default print-access-token`:

```bash
curl https://claude.googleapis.com/v1/projects/$ANTHROPIC_GOOGLE_CLOUD_PROJECT/locations/global/claudeOrganization/invoke/v1/organizations/telemetry_destinations \
    -H 'Content-Type: application/json' \
    -H 'anthropic-version: 2026-10-21' \
    -H "Authorization: Bearer $(gcloud auth application-default print-access-token)" \
    -d '{
          "endpoint_url": "https://gateway.example.com",
          "workspaces": {
            "type": "all"
          }
        }'
```

*Can a destination cover only selected workspaces instead?*

Yes. With `workspaces.type` set to `"include"`, the destination has a list of workspaces, and its coverage is limited to that list. A workspace that isn't listed sends no spans to it.

*I set `traces.max_content_bytes`, but it seems to have no effect. Was the value lost?*

Look at `traces.content_mode`, the setting that controls what exported spans contain. It defaults to `metadata_only` on create, and in that mode the destination keeps the byte limit without using it. The limit applies once `content_mode` is `content`.

*Which data does that byte limit measure?*

It measures content, which covers four things: the prompts sent to the model, the model's responses, the inputs to tools and the outputs of tools. The number is the most bytes of such content that one exported span can contain.